**Upgrading to Fable 5.2 on Amazon Bedrock: adaptive thinking included?**

*We're on Claude Fable 5.1 through Amazon Bedrock (not bedrock-runtime). I assumed every newer model carries the same thinking support.*

Claude Fable 5.2 isn't on Amazon Bedrock's list for adaptive thinking, the feature that lets Claude decide per request whether and how long to think. That platform offers it through the Messages API on these models:

- Claude Fable 5.1 and 5
- Claude Mythos 5.1 and 5
- Claude Opus 5.5, 5, 4.8 and 4.7
- Claude Sonnet 5.5 and 5
- Claude Haiku 5.5

Absent along with Fable 5.2 are Claude Mythos 5.2, Opus 5.6, Opus 4.6, Sonnet 5.6 and Sonnet 4.6. All six of those are listed on Amazon Bedrock (bedrock-runtime), which has its own model list.